**`notifications/events/heartbeat` and the stream liveness question in SEP-3415**

`notifications/events/heartbeat` belongs to the Model Context Protocol (MCP) Events Extension, defined in SEP-3415 (created 2026-10-05, status Final). Its long-term role is one of the SEP's open questions. If the core MCP protocol defines a keepalive with interval negotiation, the extension would rely on that keepalive for liveness. The heartbeat would then remain only to advance the cursor, the opaque resume position, while no events arrive. That narrower job needs messages far less often. SEP-3415 raises the possibility without deciding it.